**Design note: making a Plugins API release pipeline recoverable**

**Context.** Our pipeline uploads builds with Create a version in Claude Platform's Plugins API. A `5xx` or a lost response leaves open whether the files were stored, and the check for that is easier with data prepared before the upload.

**Decision 1: record `latest_version_id` first.** After a failure, we list the plugin's versions and inspect only those newer than the recorded value. If a run recorded none, the fallback is to inspect versions created since its first attempt.

**Decision 2: give every build distinct `release_notes`.** The `api_key_id` in a version's `created_by` identifies a key. When several runs share that key, or a run does not know the ID, comparing `release_notes` with the uploaded value supplies the extra evidence. An inconclusive result, including `null`, counts as not ours.

**Decision 3: run the check even on `x-should-retry: false`.** The header cautions against repeating a request unchecked. It does not rule out the check, for Create a version or for Create a plugin.

**Decision 4: treat unusable skills as a separate problem.** No field shows whether a stored upload completed its registration, the step that makes a version's skills usable by members in claude.ai. When our upload was stored but members cannot use the skills, we switch to the troubleshooting procedure for an upload that returns `registration_pending`. That procedure first rules out the version's content scan and the plugin's installation settings, and what follows depends on whether the plugin is pinned.